Invalidating a tunnel's token and detaching its domain are accomplished by a single operation on Claude Platform, namely archiving the MCP tunnel. An admin working in the Claude Console does this from the **MCP tunnels** list, and it can be done over the API instead. MCP tunnels on Claude Platform are a research preview feature that requires requesting access.